**One paging helper for all Claude Enterprise user-management lists?**

*Designing a small client for the Admin API. Can a single loop walk members, invites, groups and custom roles, or do I need variants?*

Plan for two variants, because these lists page in two ways.

| Lists | Style | What you send | When to stop |
| --- | --- | --- | --- |
| Members, invites | ID-based | `before_id` or `after_id`, taken from the response's `first_id` and `last_id` | `has_more` is `false` |
| Groups, custom roles | Opaque cursor | The response's `next_page` value as `page` | `next_page` is `null` |

"Opaque" means that you return the `next_page` value exactly as received, without changing it. In the ID-based style, a request carries at most one of `before_id` and `after_id`. When you iterate over results with the SDK, it fetches further pages for you.